**Reference: tool names in the Google Cloud BigQuery connector for Claude**

The Google Cloud BigQuery connector appears in the Claude marketplace under the tagline "BigQuery: Advanced analytical insights for agents." Its page, claude.com/marketplace/plugins/bigquery-connector, lets a visitor add the integration to Claude and names five tools, in this order:

```
list_dataset_ids
get_dataset_info
list_table_ids
get_table_info
execute_sql
```

The names follow a pattern that makes them easy to remember. Each one starts with a verb and continues with the thing that the verb acts on.

| Word in the name | Starts with `list` | Starts with `get` | Starts with `execute` |
|---|---|---|---|
| dataset | `list_dataset_ids` | `get_dataset_info` | |
| table | `list_table_ids` | `get_table_info` | |
| sql | | | `execute_sql` |

Both `list` tools end in `ids`, and both `get` tools end in `info`. Datasets and tables each have one of each kind. The fifth tool, `execute_sql`, is the only one with SQL in its name and the only one outside the pairs.

One point can confuse a reader who compares the tools with the description above them. The marketplace listing says that users can go beyond standard analytics by using BigQuery's advanced features, with forecasting as the example, to produce intelligence of higher value. None of the five tools has forecasting in its name. The listing describes forecasting as a feature of BigQuery, and it gives the tools by name only, without parameters or explanations.